# Troubleshooting the BigQuery REST API: four symptoms

The bigquery plugin in `anthropics/claude-tag-plugins` includes a bigquery-api skill whose endpoint reference explains several responses that are easy to misread.

**"I get `403 accessDenied`, but I can see the table."**
Two projects may be involved. The one in the URL, as in `/projects/{p}/jobs`, is the billing project: it pays for the query and needs the `bigquery.jobs.create` permission. The data may sit in another project, which the SQL reaches through fully-qualified table names. This error often means that you hold permission on one of the two projects and not on the other.

**"My job exists, but I get `404 notFound`."**
Check the `location` query parameter. A job runs in the location of the data it touches. After it exists, each `jobs.get`, `getQueryResults` and `jobs.cancel` call has to carry that same `?location=`. Omitting the parameter or giving the wrong value produces the 404, which the reference calls misleading.

**"Some of my streamed rows failed."**
The streaming insert, `POST /projects/{p}/datasets/{d}/tables/{t}/insertAll`, is not transactional. It reports problems row by row in `insertErrors`, so read that field in the response. The request body has this shape:

```json
{"rows":[{"insertId":"dedupe-key","json":{"col":"val"}}]}
```

**"My integers and booleans came back as text."**
That is the normal cell encoding. Whatever the column type, each row value arrives as a string wrapped in `{"v": "..."}`. An `INT64` looks like `"42"`, a `BOOL` like `"true"`, and a `TIMESTAMP` is a float string of seconds since the epoch, such as `"1.7234567e9"`. Repeated fields appear as `{"v": [{"v": ...}]}` and structs as `{"v": {"f": [...]}}`. The reference's advice is "Parse with the schema, not by eyeballing."